Code that watches only for 403 will miss one of the errors that another organization's key triggers in a `limited` cloud sandbox. Claude Managed Agents (beta) rolls these errors out in stages from December 14, 2026. Among the calls that fail only with such a key, 403 is the usual code, including for the rest of the Files API, but one pair answers 404. That pair is file upload requests and file download requests.